The dynamic workflows feature of self-hosted Claude Managed Agents has agents write scripts, and those scripts execute within the process of the server that you host. No sandbox surrounds them, unlike shell and file tools, which workers run in your sandboxes. Nobody has to switch the feature on: workflows are active by default. Operators should review how workflows run on their server for that reason.